**Would short test chats reveal the break?**

A brief chat may never reach the code that shortens history, adds a tool, or reloads a saved session. On Claude models with preserved thinking, Claude Fable 5.2 among them, rewriting earlier turns, the system prompt or the tool list costs the reasoning after the edit or fails the request. Recordings therefore need to reach those paths wherever the product has them: one session that triggers truncation or compaction, one with a mid-session plugin or tool connection, and one picked up from storage or following a restart. All three belong in the preserved-thinking capture set.